Years of older .NET work taught a warehouse developer to wrap every program in several layers of scaffolding. Now he only wants a quick utility that has Claude rewrite terse shipping notes for customers, and he wonders how little he can write.

With the Anthropic C# SDK, a minimal Claude API program is a plain `Program.cs` body in two parts. The `using` statements come first. Top-level statements follow, meaning code written directly in the file with no enclosing class.

```csharp
using System;
using Anthropic;
using Anthropic.Models.Messages;

AnthropicClient client = new();

var message = await client.Messages.Create(new MessageCreateParams
{
    Model = "claude-opus-5-6",
    MaxTokens = 1024,
    Messages = [ new UserMessageParam { Content = "Rewrite politely: pkg delayed, ETA Fri" } ],
});

Console.WriteLine(message);
```

That file sits inside a project made with `dotnet new console` and `dotnet add package Anthropic`, and he starts it with `dotnet run`.